A payments developer wants Claude to inspect every urgent patch. She filtered pull requests by title with the pattern `hotfix`, but a PR titled "hotfix: retry declined cards" slipped past without a run.

In the pull request filters of a Claude Code cloud scheduled task's GitHub trigger (research preview), the `matches regex` operator tests the entire field value and doesn't look for a substring. Her pattern `hotfix` therefore matches only a title that is exactly `hotfix`, with nothing before or after it. To match any title containing the word, she writes:

```
.*hotfix.*
```

Since she only needs a literal word somewhere in the title, the simpler fix is to switch the operator to `contains` with the value `hotfix`, which does substring matching without regex syntax. She makes either change in the **Edit scheduled task** dialog and clicks **Save changes**.